If you use customer-managed encryption keys (CMEK), you can find out when and why Anthropic preserved records under its own encryption instead of your key. No instance of preservation goes without a matching event, and a reason code on the event tells you what purpose it served. The place to look is the Compliance API Activity Feed.